# Decision Guide: One Claude Account or Two After Moving to the Team Plan

When a Claude Free, Pro or Max user upgrades to the Team plan, the team-creation flow may show a checkbox labeled "Keep your personal account separate." Where it appears, it decides whether you end up with one organization or two.

## Leave it unchecked if the Team should take over your existing organization

This is the default, called an in-place upgrade. The organization ID doesn't change, and some of your content, though not all, carries over into the Team plan. Treat the move as permanent: content that has entered an organization can't be returned to a personal account.

## Check it if you want your personal account to stay active

Tick the box before you finish the upgrade. The team gets a new workspace, while your existing chats, projects and personal data remain in the personal account. Your individual subscription also stays active rather than being cancelled.

With this choice you have two separate accounts, and data isn't shared between them. To move from one to the other, click your initials or name in the lower left corner and select the account you want.

## What if you keep it separate and later want only the Team plan?

Two actions are needed: cancel your paid individual subscription, and delete your individual Claude account.

| Your goal | Choice |
|---|---|
| Same organization ID, some content carried into Team | Leave the box unchecked |
| Personal chats and projects stay personal | Check the box |
| Individual subscription stays active | Check the box |